**I dragged a folder onto the Hardware Buddy window in the Claude desktop app. What am I allowed to send that way, and is there a size cap?**

You can send any kind of file, as long as the total is under 1.8MB. The Hardware Buddy window has a drop target, and dropping a folder there streams the folder's flat contents to your paired device over Bluetooth LE (BLE). REFERENCE.md in the anthropics/claude-desktop-buddy repository, which documents the BLE protocol the Claude desktop apps speak, calls this feature folder push and describes the transport as content-agnostic. GIFs, config blobs and firmware images are the examples it gives, and other content travels the same way. The 1.8MB limit covers everything in the push taken together.